**Updating, toggling, or removing a single Claude Code plugin**

When you want to update one plugin, remove it, or switch it on or off inside a Claude Code session, its details menu has the action. Run `/plugin`, go to the **Installed** tab, select the plugin, and press **Enter**. An update is started with **Update now**, removal with **Uninstall**, and the on/off switch appears as either **Enable plugin** or **Disable plugin**. The exception is **Managed** scope: plugins your organization installed that way can't be toggled or uninstalled here.